**Q: I set `availableModels` in our Claude Code policy. That covers the default model too, doesn't it? Also, can I put a ceiling on effort?**

On its own, `availableModels` in managed settings filters which models appear in the picker. To constrain the auto-selected default model as well, add `enforceAvailableModels` alongside it. The managed `availableModels` value replaces lower layers of settings rather than merging with them.

For the ceiling, use `maxEffortLevel`. It caps the effort level either for every model or per model, and it works on every provider. On Amazon Bedrock, Google Cloud's Agent Platform, Microsoft Foundry, and Claude Platform on AWS, these managed settings are the route to use, because the Claude Enterprise organization-level model controls don't reach those sessions.